Preserved thinking, which decides whether Claude can use thinking blocks returned from earlier turns, covers nine models in total, but three offerings list fewer. Claude Platform on AWS has seven. Amazon Bedrock (not bedrock-runtime) has four, and Microsoft Foundry (hosted on Azure) also has four. All three include Claude Opus 5.5, Claude Sonnet 5.5, and Claude Haiku 5.5.